**Q: Why bother with a zip file? Can't I just run the Claude for Government Web import again on my new computer and get everything back?**

That would miss your desktop work. The import from Claude for Government Web copies only what existed in the web app, so anything you did in Claude Desktop wouldn't come with it. To carry Claude Desktop work to a new computer, use the zip export from the old one, which requires that your organization allows the feature.

The zip can cover the web content too. If you ran the Web import on your old computer, the exported zip file also includes the chats and projects that came from the web app.